**Q: I've worked with the Brand Voice plugin for a while, and I recall that the tone matrix has to include social media even in its smallest form. Am I remembering that right?**

You are. The guideline template in Tribe AI's Brand Voice plugin for Claude Cowork says the tone matrix should cover at minimum three contexts: cold outreach, proposals and social media. The matrix, titled "Tone-by-Context Matrix," shows how tone flexes by context along three dimensions (formality, energy and technical depth) while voice stays constant. The template's own table goes beyond the minimum, with rows for contexts such as discovery calls, follow-up email, customer success and internal comms.